No backup of your encryption key exists on Anthropic's side, and that decides what happens to Claude data when the key goes away. Deleting the key in your key management service, scheduling it for deletion, and destroying its key material each leave Anthropic unable to recover the protected data. None of the three is a gentler option as far as Anthropic's ability to help is concerned. This holds for keys used through customer-managed encryption keys (CMEK).